An agent that relies on a memory store mounted in its cloud sandbox does not lose it because the sandbox uses `limited` networking. In Claude Managed Agents (beta), mounted stores continue to work. The code to look for is sandbox code that changes memory stores through the Claude API, such as a request to delete one, since API calls are the only thing covered by the memory store restrictions on limited sandboxes.